Usage visibility in Claude Enterprise can be extended by admins to individual users. It covers cost, product and model breakdowns and progress against spend limits, so that no one hits a surprise cutoff. Anthropic's July 2, 2026 announcement added that users can see their own usage trends over time, including the products, models and skills they rely on most and how that activity adds up in spend.